**Why deleting a chat doesn't erase it from Claude Code**

After a claude.ai chat has been brought into the Claude Desktop Code tab, by **Move to Claude Code** or with `@`, removing the chat doesn't remove its content from your computer. Its files and tool results can still be there for later sessions to read, outside any custom retention period your organization sets for chats. Deleting the session is what clears this, including on claude.ai/code when it appears there, though further copies may persist and Anthropic holds its own copy of the session. What lingers is the chat copy that Claude Code saved.